**Can I delete the Terraform setup file once we're leaving our EFS bucket?**

*I'm cleaning up our infra repo. We're phasing out the Google Cloud bucket we use for Enterprise Frontier Safeguards, and `prevent_destroy` is set anyway, so removing the setup file should be harmless, right?*

It isn't harmless. The setup file for customer-owned storage in Enterprise Frontier Safeguards (EFS, in beta) has to stay alongside its Terraform state. When the file is missing, Terraform plans the destruction of every resource that the state still tracks, and `prevent_destroy` gives no protection at that point.

Keep the two together throughout the wind-down. If your goal is to stop Anthropic's grants from being recreated, stop your pipelines from applying the file and leave the file where it is.